To pull data on how a brand appears in AI-generated answers, Claude can use `get_mentions` for mentions, `get_citations` for citations, and `get_topic_visibility` for topic visibility. Prompt-related data comes from `get_prompt_performance` and `get_prompt_results`, while `get_attribute_breakdown` and `get_engine_patterns` cover attribute breakdowns and engine patterns. All seven retrieval tools are part of OpenLens, a plugin listed in the Claude marketplace.